**Odd thing in our traces: after finishing a code change at `max` effort, Claude Fable 5.2 launched extra agents to check it. We never asked for that. Known behavior?**

Yes, Anthropic has seen it. In an agentic coding product at higher effort levels, such as `xhigh` and `max`, Anthropic observed Claude Fable 5.2 starting subagents, which are additional agents it delegates to, in order to review its own work. Claude Fable 5.1 didn't do this on the same tasks, so it can look new after an upgrade.

Pay attention to it for cost reasons: subagents can account for a large part of what a session costs. Include subagent activity when you re-baseline cost for Claude Fable 5.2 at those effort levels.